**`starting_at` in Get Cost By Dimension**

`starting_at` is the required query parameter that opens the date range on the Claude API's beta endpoint `GET /v1/organizations/analytics/cost`. It is inclusive and takes a timezone-aware RFC 3339 timestamp. Two limits apply. The value can be no earlier than 2026-01-01T00:00:00Z, and on the first page it must fall on a UTC day no more than 456 days before the current UTC day.

```
GET /v1/organizations/analytics/cost?starting_at=2026-03-01T00:00:00Z
```